**Q: I found a typo in a plugin build I uploaded through the Claude Enterprise Plugins API. Can I edit that version's files in place?**

No. In the Plugins API, which is available to Claude Enterprise organizations, a plugin version is an immutable snapshot of the plugin's files from a single upload. Once stored, its files stay as they were uploaded. Version objects have the type `plugin_version`, and their IDs start with `pluginver_`, for example `pluginver_01Jd5sK2nQ8wE4rT6yU1iO3p`.

To ship the fix, correct the files and upload them as a new version with `POST /v1/organizations/plugins/{plugin_id}/versions`. That endpoint works for organization-owned plugins in a `manual` marketplace. The result is a separate snapshot with its own `pluginver_` ID, and the build with the typo remains in the version history.